**I just added SciSpace to Claude and I'm staring at an empty chat box. What should I actually type to try it out?**

The SciSpace listing in the Claude marketplace suggests three prompts to try:

- "Find recent studies on intermittent fasting and cardiovascular health."
- "Add columns for methods, population sample and findings."
- "Search papers on retrieval-augmented generation and summarize the top 5."

The first is a search for studies on a health topic. The second asks SciSpace to add AI-generated columns to search results, which is how you build an evidence table for comparing studies side by side. The third combines a paper search with a request to summarize five of the results.